**Q: I figured Claude only benefits Hostinger's end customers and changes nothing for the team that develops Horizons. Correct?**

Hostinger reports otherwise. Dainius Kavoliunas, Head of Product for Hostinger Horizons, the company's AI website and app builder, said: "Operationally, integrating Claude has significantly accelerated our feature development cycle for Horizons." His explanation was that the model is capable of understanding complex, multi-step instructions, so the team can prototype and deploy new application templates in response to user demand. Kavoliunas added that this is a major competitive advantage for Hostinger. His remarks appear in Anthropic's case study, which does not name a specific Claude model version.